Subscribers to a meal-kit service have been cancelling, and the product team holds years of survey replies and exit comments. A developer wants a Claude agent to work out why, without settling on the first plausible story and without leaving the team unable to follow its reasoning.

For complex research with Claude's latest models, Anthropic suggests a structured approach and gives this sample prompt:

```text
Search for this information in a structured way. As you gather data, develop several
competing hypotheses. Track your confidence levels in your progress notes to improve
calibration. Regularly self-critique your approach and plan. Update a hypothesis tree or
research notes file to persist information and provide transparency. Break down this
complex research task systematically.
```

Competing hypotheses keep price, delivery delays and menu fatigue in play together. Logged confidence levels improve calibration. The hypothesis tree or notes file persists findings and lets the team inspect them. Taken together, the structure helps Claude work through a large corpus methodically and critique its findings iteratively.